Two origins are imaginable for a `request_uri` in signing in with Claude, a Beta Service, and only one of them works. A URL on your own server fails to qualify, since `auth.claude.com` doesn't fetch authorization requests from there, which is why discovery reports `request_uri_parameter_supported` as `false`. The working kind is returned by `https://auth.claude.com/v1/oauth/par` after the app sends its authorization parameters in the request body; the app then adds it to `https://auth.claude.com/oauth/authorize`. This flow is the pushed authorization request, or PAR.